**Q: I changed a user's seat tier in Claude for Government and it reverted to the old one. Do I just keep changing it back?**

Repeating the change won't help if a group mapping is behind it. In Claude for Government, directory groups can be mapped to seat tiers, which set a user's model access and usage limits. When one of the user's directory groups is mapped to a tier other than the one you picked, the mapping puts them back on the mapped tier.

Fix the cause first by changing either the mapping or the user's groups. After that, set the tier you want with the **Seat tier** dropdown on their card on the **Users** page.